**Extending attribution beyond the Messages API: a migration note**

Many codebases first send a Claude user profile ID (the `uprof_` value that identifies one end customer) from a single Python call and add other routes later. The starting point in the Anthropic Python SDK looks like this:

```python
message = client.messages.create(
    model="claude-opus-5-6",
    max_tokens=1024,
    messages=[{"role": "user", "content": "Hello, Claude"}],
    user_profile_id=profile_id,
)
```

The SDK converts `user_profile_id` into the `anthropic-user-profile-id` header. Each new route differs in a small way.

*Another language or tool.* The option is `.userProfileId()` in Java, `userProfileID` in PHP, `UserProfileID` in both C# and Go, and `--user-profile-id` in the `ant` CLI. All of them produce the same header.

*Token counting.* Send the header just as for a Messages request.

*Message Batches.* The header is the same again, but it applies to every request in the batch. A job that pools work from several customers has to be split so that each batch holds one end customer's requests.

*OpenAI SDK compatibility.* Copying the Python parameter name into the JSON body is a mistake on `/v1/chat/completions`, where the API ignores `user_profile_id` in the body. Set the header:

```text
anthropic-user-profile-id: uprof_011CZkZCu8hGbp5mYRQgUmz9
```

*Amazon Bedrock.* The placement is reversed, and the ID travels in the request body instead of the header. On other cloud platforms, the platform determines how the ID is sent, so check its rules before reusing either pattern.